Consulting an advisor model, spawning session threads and starting workflow runs can each be on or off separately for a Managed Agents agent. They correspond to the members `advisor`, `subagents` and `workflows`, each of which has `type: "enabled"` or `type: "disabled"`. An agent with no advisor shows `{"type": "disabled"}` for `advisor`, while an enabled one names the `model` available to the session's primary thread mid-turn. The `multiagent` configuration laid out this way has `type: "multiagent_20261001"`. It appears in responses from Create Agent (`POST /v1/agents`), a Claude API beta that requires the `managed-agents-2026-04-01` beta header.